A warehouse operations team reviews its agent's saved notes each morning and removes the stale ones in the afternoon. Priya, who wrote the cleanup script, worries that a note may be rewritten in the hours between review and removal. Her workaround is to read each note again by eye just before deleting it.

The beta Delete a Memory endpoint of the Claude API on Amazon Bedrock has an optional query parameter for this case, `expected_content_sha256`. With it, the memory is deleted only if its current `content_sha256`, the hash of its content, equals the value sent. The value must be given as 64 lowercase hexadecimal characters.

```
DELETE /anthropic/v1/memory_stores/{memory_store_id}/memories/{memory_id}?expected_content_sha256=<64 lowercase hex characters>
```

Priya's script sends the hash that the note had at review time. If the hashes differ, the request fails with HTTP status 409 and nothing is deleted. Leaving the parameter out deletes the memory unconditionally.